# Runbook: common on-call questions about a computer use service

The service in this runbook uses `claude-opus-5-6` with the computer use tool (`computer_toolset_20260801`), through which Claude takes screenshots and operates a desktop that our application controls.

**"The model stopped to ask whether an instruction came from us."**
The prompt injection classifiers may be the cause. Prompt injection means commands planted in content such as a webpage or image. Anthropic trains the model to resist it and also runs classifiers over the tool's results, such as screenshots. On a flag, the model is steered to verify the instruction's origin before acting. Look at what was on screen.

**"Can on-call switch the classifiers off?"**
They run automatically, and opting out goes through support at https://support.claude.com/en/. The protection isn't ideal for every use case; one without a human in the loop is an example. Do not drop the dedicated VM or container, the domain allowlist or human confirmation on the grounds that the classifiers are active, since these remain important.

**"Where is the screenshot that triggered it?"**
Search our own environment. The tool is client-side, so screenshots and files are captured and stored there and not by Anthropic. The tool is ZDR eligible, with restrictions for Covered Models.

**"A run is waiting on a terms of service checkbox."**
Route it to a human. Agreeing to terms, accepting cookies and completing financial transactions call for affirmative consent, and decisions with possible meaningful real-world consequences need human confirmation too.

**"Sales wants the feature enabled for a new customer tonight."**
First inform the end users of the relevant risks and obtain their consent.